Claude Haiku 4.5 is the sole model listed for extended thinking on Amazon Bedrock and on Microsoft Foundry hosted on Azure, with available status through the Messages API. Extended thinking is the legacy setting that combines `thinking.type: "enabled"` with `budget_tokens`. Both platform names need care. Amazon Bedrock here is separate from Amazon Bedrock (bedrock-runtime), and Foundry hosted on Azure is separate from Foundry hosted on Anthropic. Those two other variants also list Claude Opus 4.5 as available, plus Claude Opus 4.6 and Claude Sonnet 4.6 as deprecated.